**Q: Our Microsoft tenant is in a US Government cloud. Can the Microsoft 365 connector be pointed there?**

Yes, through the `azureCloud` attribute of the `managedMcpServers` entry whose `server` is `microsoft365`. In Claude Desktop on 3P (third-party), `azureCloud` selects the Microsoft cloud used for sign-in and for Microsoft Graph. It takes one of three values: `global` for commercial Microsoft 365, `us-gov-high`, or `us-gov-dod`. The US Government clouds require your organization's own app registration.

```json
{
  "name": "m365",
  "server": "microsoft365",
  "tenantId": "<your-entra-tenant-id>",
  "clientId": "<your-oauth-app-client-id>",
  "azureCloud": "us-gov-high"
}
```